The effective organization settings endpoint of the Compliance API, `GET /v1/compliance/organizations/{org_uuid}/settings`, returns the settings in force for one organization linked under your parent organization. Its values are the enforced state, computed after regulatory restrictions (HIPAA is one example), feature-availability rules, organization-type defaults and dependencies between features have been applied. Because of those layers, the response can differ from the choices that an administrator configured.